**Ruby app here. Do I have to use an environment variable for the workspace on Claude Platform on AWS, and can I skip it if we only have one?**

You can avoid the variable, but the value itself is mandatory. The workspace ID routes your requests to your Claude workspace, and Claude Platform on AWS has no default for it. Supply it through `ANTHROPIC_AWS_WORKSPACE_ID` or hand it to the constructor. With the Ruby SDK the constructor form is:

```ruby
client = Anthropic::AWSClient.new(aws_region: "...", workspace_id: "...")
```

If `AWS_REGION` and `ANTHROPIC_AWS_WORKSPACE_ID` are both in the environment, a plain `Anthropic::AWSClient.new` works. Leave the workspace ID out of both places and construction throws without sending anything.